A researcher using Anthropic's Bio-Research plugin is not tied to the MCP servers that ship pre-configured in `.mcp.json`, because any MCP server in the matching category works. The reason is that workflows are written around categories (literature, clinical trials, chemical database and so on) instead of named products. The plugin's CONNECTORS.md, in the anthropics/knowledge-work-plugins GitHub repository, labels this design "tool-agnostic."